**New to hooks here. What information does a Claude Code Interrupt hook receive, and how do I make it fire for only some interrupts?**

On top of the common input fields, such as `session_id` and `cwd`, an `Interrupt` hook gets `source` (who or what stopped the turn), `reason` (why it ended), and an optional `via` (where the interrupt came from). The event runs when an interrupt ends Claude's turn in the main conversation and requires Claude Code v2.1.335 or later.

Filtering works on `source`. Set `matcher` to one of its values, which are `user`, `session`, and `system`. For example, `"matcher": "user"` limits the hook to that source. Leave `matcher` out of the entry entirely and the hook runs for every source.